**Change request review: enabling IP allowlisting with one office range (Claude Managed Agents)**

*Requested change:* Save an allowlist containing the head office's IPv4 range, then add other addresses as people report problems.

*Status:* Returned for revision.

**Fit.** The company calls Managed Agents (beta) through the first-party Claude API, the only place where IP allowlisting works for Managed Agents, and its traffic leaves from fixed public addresses that it controls. The feature is in beta. Once enabled, covered endpoints, including those for agents, sessions and vaults, reject unlisted addresses.

**Objection 1: order of work.** The list binds the whole organization. An address that is missing loses the covered endpoints and the Claude Console together, so adding entries after the fact risks a lockout. Gather the public IPv4 and IPv6 addresses or ranges for every network in use, and have an organization admin enter all of them before saving. Home and mobile addresses can change without notice.

**Objection 2: machines not inventoried.**

| Missing from the request | Result |
| --- | --- |
| The servers that return tool results and approvals | Sessions awaiting them remain paused |
| Self-hosted sandbox workers and the sandboxes they launch | Sessions can remain queued or stop making progress |
| Staff and scripts that stop agents | No interrupt gets through, and the session runs on |

**Objection 3: a mistaken line item.** The request asks for "the address of the nightly cloud session." No such address exists to add. The allowlist applies to requests from the organization, not to agents, and that holds for cloud sessions started by a scheduled deployment. For the same reason, the list does nothing to narrow what those agents can reach. File a separate change that limits the environment's network.